A PHP tool for drafting product descriptions reuses one message object and flips its speaker with an enum value to make sample replies. Elsewhere it writes messages as arrays that hold the same enum. Following the upgrade, the flip crashes, and static analysis flags the arrays.

Both symptoms come from the Claude API PHP SDK for API version `2026-10-21`. A message's `withRole()` now accepts only the string, and PHP throws a `TypeError` when it gets a `Role` enum case. To give a message a different role, the developer builds the class for that role:

```php
AssistantMessageParam::with('A sturdy oak desk.');
```

The arrays are a milder problem. An array whose `'role'` is a `Role` case still works, but PHPStan now reports it. Writing the string, as in `'role' => 'user'`, resolves the report.